**Q: Since upgrading to Claude Opus 5, our agent transcripts have far more running commentary between tool calls. Did we misconfigure something?**

Probably not. Claude Opus 5 narrates readily during agentic work: it tends to announce what it is about to do, and its per-message output in agentic sessions is often longer than that of prior models.

To reduce the commentary, spell out the cadence and shape of the updates you want:

```text
Before your first tool call, say in one sentence what you're about to do. While working, give a brief update only when you find something important or change direction. When you finish, lead with the outcome: your first sentence should answer "what happened" or "what did you find," with supporting detail after it for readers who want it.
```

The prompt covers the start, middle and end of a task.